**Object Lock default retention on an EFS bucket**

An Object Lock default retention must not be set on the S3 bucket used for Enterprise Frontier Safeguards (EFS) on Amazon Bedrock. AWS will accept a bucket configured this way, but deliveries to it then fail. A second setting has the same effect and is equally off limits: a bucket policy that denies uploads without an encryption header. The rule applies to whoever holds the bucket, whether that is the platform serving Claude or its end customer.